# Briefing for a Go Developer Joining a Managed Agents Project

You will be writing Go against Claude Managed Agents, a beta product whose resources live under `client.Beta.*`. Many examples you come across will be in Python or TypeScript, so a few translations are worth learning on day one.

Start with streaming. Where Python code calls `sessions.events.stream`, Go has `client.Beta.Sessions.Events.StreamEvents`. A method named `Stream` is not what you are looking for. Events of a session thread follow the same pattern with `client.Beta.Sessions.Threads.Events.StreamEvents`.

Next is the self-hosted worker class, `EnvironmentWorker`. In Go it comes from `anthropic-sdk-go/v2/lib/environments`. When you read a teammate's code, the Python module is `anthropic.lib.environments` and the TypeScript one is `@anthropic-ai/sdk/helpers/beta/environments`.

Last, check which removal methods a resource has before you write teardown code, because the set varies.

- Environments, Sessions, Vaults, Credentials and Memory Stores give you a choice. `Sessions.Delete` and `Sessions.Archive` both exist, and so do `Vaults.Credentials.Delete` and `Vaults.Credentials.Archive`.
- Agents and Session Threads can only be archived, through `Agents.Archive` and `Sessions.Threads.Archive`.
- Session Resources, Files, Skills and Memories can only be deleted, for example with `Sessions.Resources.Delete` or `MemoryStores.Memories.Delete`.

Treat `client.Beta.Agents.Archive` as a one-way action. An archived agent stays archived, since the API offers no unarchive, so keep that call out of routine teardown for any agent that future sessions still need.